**Q: Where does change control fit when you build AI software for regulated drug development?**

Anthropic's Enterprise AI Transformation Guide for Life Sciences treats change control as something to build in from the start. Software that supports regulated development and manufacturing must meet Good Practice (GxP) expectations and, for electronic records and signatures, 21 CFR Part 11. Change control is the practice of documenting and reviewing modifications before they reach a regulated environment, so the review comes first and the change goes in afterward. The guide lists it alongside validation appropriate to the system's risk, tamper-evident audit trails, and data integrity that meets ALCOA+ principles. It also warns that retrofitting compliance after deployment is costly and sometimes impossible without rebuilding.